Retrying a rejected prompt will not help when a Claude Managed Agents session is paused at `budget_reached`, the idle state entered at the spending cap. Every event that would begin new work gets a 400 in that state, and the error names the accepted list of settle events (`user.tool_confirmation`, `user.tool_result`, `user.custom_tool_result`, `user.interrupt`). An ordinary chat turn falls on the rejected side, which rules out `user.message` as a way to nudge the agent onward.